**Glossary: terms around permission policies in Claude Managed Agents**

Claude Managed Agents is in beta. Its permission policies (`auto`, `always_ask`, `always_allow`) control which agent, MCP, and custom tool calls can run. The terms below come up often when working with them.

**Beta header.** A header that opens experimental features and new model capabilities on Claude Platform before they join the standard API. Permission policies need `managed-agents-2026-04-01`.

**Custom tool.** A tool that your own application executes. Since your code does the running, each call's permission outcome has to be checked first.

**Environment worker.** An SDK component that, in Python SDK 2.16.0, TypeScript SDK 1.16.0, Go SDK 2.17.0 and later versions, acts on the permission outcome of each custom tool call the same way the SDK tool runners do. It does not approve anything on your behalf: when a call evaluates to `ask`, your application sends the confirmation. Older workers can run denied calls.

**`evaluated_permission`.** The field that holds a tool call's permission outcome, which is `allow`, `ask`, or `deny`. Java and PHP code reads it as `evaluatedPermission`, and C# and Go code reads it as `EvaluatedPermission`.

**Session event stream.** The channel to a running session. Through it you send events, stream the agent's responses, and interrupt or redirect the session while it works.

**Skills.** Reusable, filesystem-based expertise that you attach to an agent for domain-specific workflows.

**`user.tool_confirmation`.** The event that answers an `ask` call, with `result` set to `"allow"` or `"deny"`.